**`ToolUseBlock` under programmatic tool calling (Anthropic Go SDK)**

`anthropic.ToolUseBlock` is the block type that represents a pending call in programmatic tool calling on the Claude API. Programmatic tool calling applies to a custom tool whose `ToolParam` sets `AllowedCallers` and which is declared beside `CodeExecutionTool20260120Param`. When a call to such a tool is waiting for your Go program to answer, the response contains it as a `ToolUseBlock`.

```go
for _, block := range response.Content {
    switch block.AsAny().(type) {
    case anthropic.ToolUseBlock:
        fmt.Println("pending tool call")
    }
}
```